Nadia, a QA engineer, wants to see exactly which passages a paper-search function hands to her team's Claude agent. Her workaround has been to run whole conversations and guess from the final answers.

A LangChain tool, a Python function decorated with `@tool` so an agent can call it, can be run on its own. The Claude Cookbook tutorial "Claude RAG agents with LangChain v1" (March 14, 2024, `langchain==0.1.11`) defines `arxiv_search(query: str) -> str`, which embeds the query with Voyage AI's `voyage-2`, fetches the top five Pinecone matches and joins their text. It then calls the tool the same way the agent executes it:

```python
print(arxiv_search.run(tool_input={"query": "can you tell me about llama 2?"}))
```

The `tool_input` key `query` matches the function's parameter. The output is raw chunk text, not a written answer: in the tutorial's run it included benchmark table fragments, Llama 2 model card text and Code Llama paper passages.